Older, looser limits can persist for the entire remaining life of a Claude Managed Agents (beta) session that began before you made its environment stricter. Closing that gap takes two actions: stop the earlier sessions, and create fresh ones. Do both whenever you tighten an environment, for example by changing its `networking` type from `unrestricted` to `limited`.